Planning next year's work on a freight-dispatch assistant, an engineering lead needs to know how long each Claude model in the codebase will stay usable. Several services call different versions, and the current record is a hand-kept list of rumored shutdown dates.

One page on Claude Platform replaces that list. "Model deprecations," at https://platform.claude.com/docs/en/about-claude/model-deprecations, gives the lifecycle status and retirement commitments for every Claude model, so the lead can check each version in use in a single place.

Claude Opus 4.8 (`claude-opus-4-8`) shows what those two facts look like. Its status is Active (legacy): still available, though Claude Opus 5.6 is the current Opus model and developers should consider migrating to it. Its retirement is not sooner than May 28, 2027, which the lead should record as an earliest possible date.